**What an MCP server must put in its discovery answer**

A server author implementing `server/discover` for Model Context Protocol (MCP) version 2026-07-28 must return a string `resultType`, a string array `supportedVersions`, a `capabilities` value of type `ServerCapabilities`, a numeric `ttlMs`, and a `cacheScope` of either `"public"` or `"private"`. The author may add an `instructions` string and a `_meta` value of type `ResultMetaObject`, and keys beyond these are permitted too. Together these make up the `DiscoverResult` object.